Announcements that drive adoption of a new tool read as though someone at the company wrote them. That is the reason an organization rolling out Claude Code should not paste template messages unchanged. The wording should be reworked to sound like the organization, the sample tasks should be replaced with actual bugs and modules from its repositories, and text in square brackets must be substituted with real values. The Claude Code communications kit asks for all of this and labels its entire contents as drafts to be edited before sending.